# Design note: limits and cleanup in the Ruby MCP tutorial client

The Ruby client in the Model Context Protocol (MCP) "Build an MCP client" tutorial runs tools from an MCP server on Claude's behalf. This note records how the design keeps that work bounded.

**Turns.** For each query, Claude selects tools, the client runs them and sends back the results, and the sequence starts over. It finishes when Claude replies with no tool call or when `MAX_TOOL_TURNS` is reached, and the user then sees the response. The cap exists so that one query cannot loop indefinitely, and a client with such a loop should have one.

**Behavior at the cap.** The client keeps the last response's text and, if that response asked for more tools, appends a notice:

```ruby
if response.content.any?(Anthropic::Models::ToolUseBlock)
  final_text << "[Stopped after #{MAX_TOOL_TURNS} tool-use turns]"
end
```

A user who sees `[Stopped after 10 tool-use turns]` is therefore reading the text gathered up to that point, from a query in which Claude kept requesting tools.

**Connections.** The transport, which links client and server, should always be closed once the work is done. Ruby's `begin`...`ensure` is the construct to use for that cleanup. The client should also handle server disconnections.

**Trust.** Three security practices apply: store API keys securely in `.env`, validate the responses that come from the server, and be cautious with tool permissions.